**Q: Once I replace our beta MCP tunnel, people's connectors in claude.ai will just follow along, won't they?**

Members have to move over. When you replace a Claude Enterprise tunnel marked "This is a beta tunnel," the new tunnel has a new domain, which gives each connector a new URL.

Ask an Owner (Owner or Primary Owner) to add each connector that wasn't added during the new tunnel's setup, and keep the old connectors in place for now. Next, ask members to connect again. Wait until they have connected before removing anything. At that point, an Owner opens **Organization settings > Connectors** and removes each custom connector that points at the old domain.